After her company opens a new regional office, an operations administrator wants a script that shows how staff are currently grouped in Zoom's workforce tools and then adds a group for the new office.

Both tasks use one path in the Zoom Workforce Management API, and the HTTP method decides which action happens. The Zoom plugin's reference in Anthropic's knowledge-work-plugins repository lists them under the Organizational Groups tag:

```
GET /workforce-management/organizational-groups
POST /workforce-management/organizational-groups
```

The GET request gets multiple organizational groups, and its operation ID, the name Zoom's API description gives the call, is `getMultipleOrganizationalGroups`. The POST request creates an organizational group and has the operation ID `createOrganizationalGroup`. Her script sends GET to review the existing groups and POST to add the new one, each under the base URL `https://api.zoom.us/v2`.